**Everything we build lives on AWS, and we really want Claude Sonnet 5.6 or Claude Opus 5.6 for book-length drafts that get cut off. Where can those two resume?**

Use Claude Platform on AWS. Resumable Messages, the beta that lets a long response pause and finish in a later request using a resumption token, are offered through three AWS options: Amazon Bedrock, Amazon Bedrock (bedrock-runtime) and Claude Platform on AWS. Only the last of these lists Claude Opus 5.6 and Claude Sonnet 5.6 as supported.

Both Bedrock lists include Claude Opus 5.5 and Claude Sonnet 5.5 but leave out the 5.6 versions. Neither Bedrock offering has the beta in AWS GovCloud, and bedrock-runtime supports it through InvokeModel only.